**Troubleshooting async calls after upgrading to Anthropic Java SDK 3.12.0**

Version 3.12.0 of the Anthropic Java SDK, released on 2026-11-20, changed which threads carry asynchronous work. Three symptoms trace back to that release.

*Symptom: callbacks run on unfamiliar threads.* This is expected. The release moved async requests, together with any callbacks chained onto the futures they return, to a dedicated pool of at most 64 threads. That work no longer runs on the HTTP client's threads or on the common pool.

*Symptom: under heavy load, the thread that made an async call ends up doing the work itself.* The pool is full. Once all 64 threads are occupied, further work executes in whichever thread submits it, and the submitting thread can be the one that made the call. Check whether your callbacks block, for example by waiting on a database write or on another service, because a blocked callback holds its thread. If they do, supply your own executor through the `completionExecutor` client option, which 3.12.0 introduced and on which the SDK runs async work.

*Symptom: futures fail with `RejectedExecutionException` during shutdown.* The client was closed while an async call was still in flight, and since 3.12.0 such a call fails with that exception. If the results matter, wait for the outstanding futures to complete and close the client afterwards. If they do not, handle the exception as part of the shutdown path.